Only one of a user's three tokens dies instantly when an app's lasting link to their Claude account is ended, and it is the refresh token. Expect the access token to keep working for up to a few minutes, and expect the ID token to be valid until 10 minutes after it was issued. These timings apply in the signing in with Claude beta regardless of who acts, developer or user, and they describe what follows unlinking a sign-in connection.